To predict whether the Claude API will reject an oversized request, ask two questions. Is the input by itself bigger than the context window? Then the result is the same on all Claude models: a 400 `invalid_request_error`, "prompt is too long". Does the input fit, with only the addition of `max_tokens` pushing the total past the window? Then the model version decides: acceptance on Claude 4.5 models and newer, and a validation error by default on older ones, which a beta header can change. These two cases make up the API's context window overflow behavior.